For months, Amara has maintained her own try-again logic in a C# tutoring app that calls Claude. The API provider that she goes through doesn't handle fallbacks on the server, so her code makes the backup attempt itself, and she is tired of patching it.

The Anthropic C# SDK has a built-in option for this case. Version 0.5.0 of its Anthropic.Aws package, released on 2026-06-09, added client-side fallbacks middleware for API providers that do not support server-side fallbacks. Client-side means that the fallback handling runs in the SDK client within her application, not on the provider's servers. Amara updates Anthropic.Aws to 0.5.0 and evaluates that middleware as a replacement for her hand-written logic. The same release added support for server-side fallbacks on refusal; the middleware is the piece intended for providers that lack server-side fallbacks.